A plugin may appear in Cowork even though you never installed it, carrying the message **This plugin is required by your organization** and offering no way for you to remove it. On Team and Enterprise plans, that happens when an administrator has made it mandatory for all members, which triggers automatic installation. It is a required plugin.